An operations analyst at a marketing agency keeps a spreadsheet of every time someone turned automatic refilling of prepaid usage credits on or off. She fills it in from hallway conversations and wants a reliable source, ideally with the amounts.

Claude's Compliance API activity feed records these changes as three types: `prepaid_extra_usage_auto_reload_enabled`, `prepaid_extra_usage_auto_reload_disabled` and `prepaid_extra_usage_auto_reload_settings_updated`. For example, this request returns the settings changes:

```
GET /v1/compliance/activities?activity_types[]=prepaid_extra_usage_auto_reload_settings_updated
```

The amounts column will stay empty, though. The schemas of these three types list only the common fields `type`, `actor`, `id`, `created_at`, `organization_id` and `organization_uuid`, with no amount fields. They show that auto-reload was enabled, disabled or updated and who acted, but not the values involved.